**Finding expenses with missing receipts**

An owner who wants "expenses over USD 75 with no receipt attached" can get that list, because filtering on whether a receipt is attached is built into Expensify search as a first-class option. The report-builder skill of Anthropic's Small Business plugin points to this query as a useful report. The same connector can search trips, invoices, single expenses and whole expense reports, and it returns category-grouped totals and approval-state statuses. It cannot write anything, since the skill describes Expensify as read-only.